**Would an IAM policy change let our self-hosted agents use a memory store? We run Managed Agents via Claude Platform on AWS.**

The restriction comes from the environment type. On Claude Platform on AWS, Managed Agents sessions on self-hosted environments cannot attach memory stores, and the attempt is rejected when the session is created. You'll see the failure at session create, before the session runs.

Any session that needs a memory store has to use a cloud environment, where memory stores attach as usual. If only some of your agents depend on one, create those sessions on a cloud environment and keep the others on your self-hosted environment with no memory store attached.